A developer at an appliance repair service has set a customer's name and email in `window.zoomCampaignSdkConfig`, the configuration object for the Zoom Virtual Agent web SDK. She now needs the running chat to refresh what it knows about that customer.

The Zoom plugin in anthropics/knowledge-work-plugins covers this in its Virtual Agent example on runtime user context refresh. The method that does the refresh is `window.zoomCampaignSdk.updateUserContext()`, and the example calls it from an async handler for the `zoomCampaignSdk:ready` event:

```javascript
window.addEventListener('zoomCampaignSdk:ready', async () => {
  if (window.zoomCampaignSdk.waitForReady) {
    await window.zoomCampaignSdk.waitForReady();
  }
  window.zoomCampaignSdk.updateUserContext();
});
```

Order matters when copying it. The handler first checks whether `waitForReady` exists on the SDK object and awaits it only if it does. After that, `updateUserContext()` is called with no arguments, whether or not the wait took place. The handler is declared `async` so that it can use `await`.